**Q: Format of MCP server `instructions`? Object, array, schema?**

Just a string of plain text. A Model Context Protocol (MCP) server returns it in its `server/discover` result. A travel server might send this:

```json
{
  "instructions": "Call searchFlights and searchHotels before bookVacation. Search results expire after 10 minutes."
}
```

Those two sentences give the model a tool order (run both searches before booking) and a time limit (results last 10 minutes). The AI application can place the string in the model's context. Treat it as guidance only, because the model might not see it or might not follow it. If the 10-minute expiry is a real limit, the server's code has to enforce it.